Mandatory location collection for platform security and anti-abuse applies to Claude's consumer products, such as Claude Free, Pro and Max. Anthropic uses the IP address and other signals to infer a coarse-grained location at the country/region level. It does so for three purposes: to ensure that usage of Claude complies with Anthropic's terms, to prevent abuse, and to show users the features available in their region. Users cannot toggle it off.